**Fresh install of self-hosted Claude Managed Agents and sessions won't take any repository at all. Also, our Git server listens on 8443. Where do I start?**

Start with `git.allowed_hostnames` (environment variable `CMA_GIT__ALLOWED_HOSTNAMES`). It has no default, and until it's set the server accepts no repositories. It lists the Git hosts that a session's repositories can live on.

For your port, write it into the entry: `git.example.com:8443` allows that one port. A bare `git.example.com` allows port 443. Matching is exact, which means wildcards aren't supported and an entry doesn't extend to subdomains, so `example.com` won't admit `git.example.com`. List each host by its full name, then restart the servers after editing the settings file.